# How to fix project messages that point at your own computer or app

Threads in a Claude Code project are cloud sessions unless you let Claude run one on your computer, which it does through Remote Control, the feature that connects claude.ai to a Claude Code session on your machine. Projects are in public beta on Pro, Max, Ultra, Team, and Enterprise plans. Three messages call for a fix on your side.

## Reconnect after "Lost contact with your folder"

The Claude Code session on your computer stopped responding. Usually the computer went to sleep, or the desktop app or `claude remote-control` quit.

1. Wake the computer.
2. Check whether the desktop app or `claude remote-control` is still running there.
3. If the desktop app is closed, reopen it and confirm that the Remote Control dropdown still reads **Continue and start new sessions** or **Only start new sessions**.
4. If you connected from a terminal and the command is no longer running, start it again in the same folder:

```bash
claude remote-control
```

## Update after "Claude is out of date on your device"

A computer that runs a project thread needs Claude Code v2.1.302 or later.

1. Update Claude Code on the computer you picked. If the desktop app is what connects the folder, update the desktop app.
2. Ask Claude to run the task again.

## Refresh after "Couldn't show the setup proposal"

Here the app you have open is older than the **Setup recommendations** that Claude sent. Any of these is a valid next step: refresh the page, restart the desktop app, or ask Claude to propose the setup again.